The breakdown-diagnosis skill in Anthropic's Claude for Manufacturing plugin fixes the layout of every candidate cause it ranks. Each is written under the same three sub-headings, in this order: Evidence / First check / Expected fix and repair path. The leading candidate is no exception. With fixed headings, a missing expected fix shows up as an empty heading that a reader can see. The skill notes that a rerun found the leading candidate silently lacking one while candidate 2 had it.